**Q: Is the "Invalid signature in thinking block" 400 tied to some account setting, or will all of our Claude accounts see it? We redo old turns when a user corrects a typo.**

It depends on the model. The error comes from replaying edited history along with thinking blocks, and it reads `Invalid signature in thinking block ... bound to a different conversation`.

Four models return it on every account: Claude Fable 5.2, Claude Mythos 5.2, Claude Opus 5.6 and Claude Sonnet 5.6. Five more return the same 400 under preserved thinking: Claude Fable 5.1, Claude Mythos 5.1, Claude Opus 5.5, Claude Sonnet 5.5 and Claude Haiku 5.5. Rewriting a turn to fix a typo is an edit, so keep the transcript append-only and send the correction as a new message.